Schema keys and struct tags line up in the Claude Go SDK's example of structured outputs (schema-conforming responses) with a raw JSON schema. The schema side uses small string maps for properties, a string slice for required names and a plain `false`:

```go
"properties": map[string]any{
	"plan_interest":  map[string]string{"type": "string"},
	"demo_requested": map[string]string{"type": "boolean"},
},
"required":             []string{"plan_interest", "demo_requested"},
"additionalProperties": false,
```

On the struct side, the `PlanInterest string` field carries the tag `json:"plan_interest"`. The JSON to unmarshal is found by looping over `message.Content` and switching on `block.AsAny().(type)` until the case `anthropic.TextBlock` matches.